**Briefing: preparing incident response for higher volume**

*Based on Anthropic's Zero Trust for AI agents guide*

**Rehearse five incidents at once.** A tabletop exercise is a rehearsal of an incident scenario. The standard one assumes that a single critical CVE (a publicly catalogued vulnerability) with a working exploit hits on a Monday. The guide recommends running the version in which five hit in the same week. Intake, triage and remediation tracking should scale to match, and the guide says plainly that "a workflow built around a spreadsheet and a weekly meeting will not keep up." Teams should plan for finding volume to grow by an order of magnitude and rehearse it before it happens.

**Settle emergency authority early.** In the guide's view, a two-week change-approval cycle for production patches is a security risk in its own right. Emergency containment actions, such as taking a service offline, rotating a credential or blocking a network path, face the same problem. Three questions need answers in advance: who can authorize these actions, how fast they can be authorized, and what evidence is required. The authorization path should be practiced so that nobody improvises it during an incident.

**Free responders for decisions.** The guide does not propose removing humans from the loop. It proposes automating the bookkeeping, which means evidence collection, enrichment, correlation and documentation, while people keep the containment calls, disclosure calls and customer-communications calls. Collecting evidence and preparing write-ups should never set the limit on how fast a person can decide during an incident.